**Corporate Legal plugin: M&A skills, and when to skip it**

The Corporate Legal plugin for Claude Cowork ships with M&A skills, including `/diligence-issue-extraction` and `/tabular-review`. These skills come already structured to walk a data room, pull the provisions that matter on a change of control, and cite every finding back to its source document. Installing the plugin is optional. If an admin manages plugins and Corporate Legal isn't available yet, skip it, because a plain diligence prompt works without it.